While reading old Model Context Protocol (MCP) community threads for a conference talk, Aiko notices that collaborative teams seemed to come from two different places and follow different habits. She wants to explain why that was tidied up.

SEP-1302, an MCP proposal created on 2025-08-05, gave the reasons. The community had self-organized into separate systems. The Steering group managed a handful of groups through Discord channels such as security, auth and agents. The "CWG Discord" ran a semi-formal process for grassroots initiatives such as hosting, UI, tool-interfaces and search-tools.

After SEP-994 resulted in merging the Discord communities, SEP-1302 set three aims: merge the initiatives into one unified approach, standardize how groups are created and retired, and distinguish interest groups, which brainstorm possible problems, from working groups, which push forward specific solutions.